Remote Control is the Claude Code feature that connects claude.ai/code or the Claude mobile app to a session running on your own machine. It can be started from three places: the CLI, the Claude Desktop app, and the VS Code extension. The CLI has three invocation modes. Server mode uses `claude remote-control`, an interactive session uses `claude --remote-control`, and a session that is already open uses `/remote-control`. The Desktop app and VS Code rely on the `/remote-control` command. The feature is available on Pro, Max, Ultra, Team, and Enterprise plans, and API keys are not supported.